# Code review: an Entra ID gateway configuration for Claude Desktop on 3P

The gateway in this review validates tokens as an OAuth resource server, and users sign in with Microsoft Entra ID. The draft uses `inferenceGatewayOidc`, a deprecated but still working key available since Claude Desktop 1.6889.0.

```json
{
  "inferenceGatewayOidc": {
    "clientId": "<client-id>",
    "issuer": "https://login.microsoftonline.com/{tenant-id}/v2.0/.well-known/openid-configuration",
    "resource": "https://gateway.example.com",
    "redirectPort": 8400
  }
}
```

**`issuer`.** Drop `/.well-known/openid-configuration`. The attribute takes the HTTPS discovery URL without that suffix, with a trailing slash if the discovery document's own `issuer` has one. The alternative to `issuer` is setting `authorizationUrl` and `tokenUrl` together.

**Missing `bearerTokenType`.** The default is `id_token`, whose audience (`aud`) is `clientId`. A resource server needs `access_token`, and that token's audience must be the gateway.

**`resource`.** Remove it. It names the access-token audience (an https URL or an AD FS relying-party identifier) and belongs only with `access_token` mode and an identity provider that supports RFC 8707. For Entra ID it stays unset. Any change to it also makes users sign in again.

**Missing `scopes`.** Entra ID derives the audience from the scopes, so access-token mode needs the gateway's API scope in this space-separated string.

**`redirectPort`.** Entra ID accepts any loopback port, so leave this unset and a free port is used each time. A fixed port is for providers that demand an exact match, such as Okta, where `http://127.0.0.1:<port>/callback` gets registered (`http://localhost:<port>/callback` if `redirectHost` is `localhost`).

Revised:

```json
{
  "inferenceGatewayOidc": {
    "clientId": "<client-id>",
    "issuer": "https://login.microsoftonline.com/{tenant-id}/v2.0",
    "bearerTokenType": "access_token",
    "scopes": "api://<server-app-id>/.default"
  }
}
```